**Comparison: conventional internal apps and Claude Cowork skills, as Jamf's Nick Benyo sees them**

Nick Benyo, a software engineer on Jamf's Enterprise AI and Automation team, contrasted conventionally built software with skills, the guided workflows his team builds in Claude Cowork. All of the claims below are his, from a Q&A with Anthropic.

| Aspect | Conventional approach | Claude Cowork |
|---|---|---|
| Build effort | Something comparable to Jamf's self-evaluation skill took a full team and three months at a previous employer | The self-evaluation skill took under 45 minutes |
| Handling surprises | React workflows are rigid and break when something goes wrong or a step doesn't apply | Adaptive by default |
| Reuse | A one-off script | Reusable by default, a tool anyone on the team can pick up and run |

**Scope of the build.** The skill behind the 45-minute figure guides engineers through their performance self-evaluation. Benyo described it as a conversational UI with branching logic, role-based filtering, Jira integration, progress tracking and structured file export.

**Testing.** Benyo called testing just as fast as building. He told the skill to sample a few questions from each competency instead of running the full set, and it adjusted on the fly. That required no code change and no redeployment, and he said a single prompt had the test framework up and running.

**Where the contrast is sharpest.** Benyo has worked with teams that run full React web apps for provisioning resources and spinning up pipelines, usually with an entire team building and maintaining them. He sees structured workflows like these as the big untapped opportunity for Cowork, and argued that their rigidity makes them a stronger case than the evaluation skill.